**Q: What are the REST routes for managing agents in Claude Managed Agents?**

There are five. In Managed Agents, an agent is a persisted, versioned object holding the model, system prompt, tools, MCP servers and skills that sessions run with. You manage it through these calls:

- Create: `POST /v1/agents`
- List: `GET /v1/agents`
- Get: `GET /v1/agents/{id}`
- Update: `POST /v1/agents/{id}`
- Archive: `POST /v1/agents/{id}/archive`

Note the verb for updates: you send a `POST` to the agent's own path. That path also serves reads with `GET`, and the response's `version` field tells you the current latest version. Agents have no delete operation, so archive is the call that retires one, and it can't be reversed.